Viewing your own user information and viewing all user information go through an identical set of 15 Zoom APIs, such as List users, Get a user's token, Get user settings, Get a user and Get a user presence status. The Zoom plugin in the anthropics/knowledge-work-plugins repository records two classic OAuth scopes over that set, which differ in their descriptions. "View your user information" belongs to `user:read`, and "View all user information" belongs to `user:read:admin`.